An app built for one purpose, a cooking helper for instance, wants replies whose tone and behavior suit that purpose. One sentence is enough to have an effect on current Claude models (Claude 4.6 and later, and Claude Haiku 4.5), for example "You are a friendly assistant for home cooks." The sentence belongs in the system prompt of the Claude API request. The technique is known as giving Claude a role.